**I need one API key that works across several Claude Platform workspaces. Would getting promoted inside a workspace let me create it?**

A workspace promotion won't settle it. What you describe is a key scoped to the organization, where each Claude API request sends a workspace ID header to choose the workspace. Whether you can create such a key is determined by your organization role, the role you hold across the whole organization. The same holds for service account keys and for keys for the default workspace.

The Workspace Limited Developer, Workspace Developer and Workspace Admin roles cover personal keys and legacy workspace keys in your own workspace, with the Claude Code workspace as an exception. So the role to check is your organization role.